**No search for a simple fact**

*Bug report, maybe? Web search is enabled on my `claude-opus-5-6` request, but asking "How many sides does a hexagon have?" triggered zero searches.*

That is expected behavior. A Messages API request that omits `tool_choice` gets the default, `{"type": "auto"}`, under which Claude decides on each turn whether to call a tool or reply directly. A call happens when two things are true: the request maps to the capability that the tool describes, and the answer isn't already in context. A hexagon's side count is stable knowledge, one of three cases that get a direct reply. The other two are creative tasks and conversational turns. Listing a tool makes it available without making it mandatory.